**Self-hosted sandbox vs. running the code locally: does Claude need a different setup, and how do API-calling tools still work?**

From Claude's side, self-managed sandboxed execution of programmatic tool calling is the same approach as client-side direct execution. You supply a code execution tool, describe the available functions, and Claude calls the tool with code. The difference is where that code runs: inside a sandboxed container with security restrictions, for example no network egress.

Such restrictions affect tools that depend on external resources. If the sandbox blocks outbound traffic, a function that queries a remote shipping API can't reach it from inside. You need a protocol that runs those tool calls outside the sandbox, and building it is your responsibility in this approach.